**Q: My MCP code sets `includeContext` to `"allServers"`. I thought that value was only soft-deprecated, so there's no rush, right?**

That was its earlier status. The `includeContext` values `"thisServer"` and `"allServers"` had been soft-deprecated since Model Context Protocol (MCP) protocol version `2025-11-25`, and revision 2026-07-28 reclassified both as Deprecated (SEP-2596), which schedules them for removal. They will be removed no later than the Sampling feature itself, which the same revision also deprecated. The fix is small: leave the field out altogether, or set it to `"none"`.

```json
"includeContext": "none"
```